Handing an agent a codebase from GitHub is done at the session level in Claude Managed Agents (beta): the repository is mounted as a resource of the session. In PHP you describe it with a plain array that gives the repository address, the mount location and a GitHub token, then pass that array inside `resources` when creating the session. The resource type that makes this work is `github_repository`.

```php
$repo = [
    'type' => 'github_repository',
    'url' => 'https://github.com/org/backend',
    'mount_path' => '/workspace/backend',
    'authorization_token' => 'ghp_your_github_token',
];

$session = $client->beta->sessions->create(
    agent: $agent->id,
    environmentID: $environment->id,
    asyncTools: ['type' => 'enabled'],
    vaultIDs: [$vault->id],
    resources: [$repo],
);
```